**More context is better, right? I was going to just give Cowork my whole Documents folder so it never misses anything.**

Narrower works better. In Claude Cowork, pick a working folder scoped to a single project or stream of work. Claude doesn't need your entire documents folder, only the one containing the files the task calls for. What makes a folder useful is that it holds the right context for the job: the source materials, the relevant documents, and any templates you want followed. If you're preparing a report for one client, choose that client's folder, with its notes, prior documents and your report template, and leave the rest of your files out.